Relegation of a Model Context Protocol (MCP) SDK to a lower tier has grounds beyond conformance test failures. An SDK may be relegated if issues remain unaddressed for two months. A Tier 1 SDK may also be relegated if it consistently fails to surface specification deprecations in the way the Tier 1 SDK Obligations require. The SDK Working Group decides each relegation and records it together with its rationale.